Triggers and actions for Telegram, YouTube, Instagram, LinkedIn, and Typeform are advertised by one plugin listing in the Claude marketplace. The same description also includes Google Ads, Facebook Lead Ads, and webhooks, for eight named entries in total. A user looking to build an automation around any of these will find them named on the listing for the Zapier plugin.